`Content` on `BetaManagedAgentsUserCustomToolResultEventParams` holds what a custom tool produced when C# code reports back to a Claude Managed Agents (beta) session. It is a collection, filled here with one `BetaManagedAgentsTextBlock` whose `Text` is the tool's output. If that output is null or an empty string, the literal "(no output)" takes its place.

```csharp
var result = new BetaManagedAgentsUserCustomToolResultEventParams
{
    CustomToolUseID = call.ID,
    Content = [new BetaManagedAgentsTextBlock { Text = string.IsNullOrEmpty(text) ? "(no output)" : text }],
    IsError = false,
};
```